**Q: I planned to call voyage-4-nano through MongoDB's Atlas API and store 1024-dimension vectors like the other Voyage 4 models. Anything wrong with that plan?**

Two things. First, Voyage AI's `voyage-4-nano` is not available through the Atlas Embedding and Reranking API. It is an open-weight embedding model under the Apache 2.0 license, so you download it from Hugging Face (`voyageai/voyage-4-nano`) and run it yourself.

Second, its default vector size differs. `voyage-4-large`, `voyage-4` and `voyage-4-lite` default to 1024 dimensions, while `voyage-4-nano` defaults to 2048. It does support 1024, along with 256 and 512, but those are options and not the default. Its context length is 32,000 tokens, the same as those three models.